Upgrading an executor model to Claude Fable 5.2 or Claude Mythos 5.2 while leaving its advisor on Claude Fable 5.1 or Claude Mythos 5.1 produces a 400 `invalid_request_error`, and so does every other advisor outside the 5.2 pair. The rule comes from the beta advisor tool, where the advising model can't be less capable than the executor it advises. Both settings should therefore move together. When the executor changes, set this field in the advisor tool definition, or use `claude-mythos-5-2` as its value:

```json
{"model": "claude-fable-5-2"}
```